**Can one tenant send messages to another tenant's session in the Kubernetes hosting example for the Claude Agent SDK?**

No. The gateway in the Tier 3 Kubernetes (pod-per-session) example in Anthropic's claude-cookbooks repository enforces session ownership per tenant. The gateway is the FastAPI service that creates agent pods and routes each session's messages to the right pod. Every bearer token listed in `GATEWAY_TENANTS` maps to a tenant, and whichever tenant creates a session becomes its owner. A request for that session from any other tenant gets a 403.

The deployment steps create the token map as token:tenant pairs:

```bash
kubectl -n claude-agent create secret generic gateway-tenants \
    --from-literal=GATEWAY_TENANTS="$(openssl rand -hex 16):tenant-a,$(openssl rand -hex 16):tenant-b"
```

With this map, a session created with the `tenant-a` token returns 403 to the `tenant-b` token.